When an older Claude Code still points at Sonnet 4.5

Wei administers locked-down laptops running a Claude Code build older than v2.1.332 against Google Cloud's Agent Platform. Requests fail when developers pick Sonnet, yet a search of the configuration finds no mention of Sonnet 4.5.

The reference is built in. Before v2.1.332, on Agent Platform or Microsoft Foundry, the `sonnet` alias resolves to Sonnet 4.5, which has retired on those platforms. On Microsoft Foundry the default model resolves to it as well.

Wei redirects the alias to a newer model and sets the Opus variable alongside it:

```bash
export ANTHROPIC_DEFAULT_SONNET_MODEL='claude-sonnet-5'
export ANTHROPIC_DEFAULT_OPUS_MODEL='claude-opus-4-8'
```

The second line matters: without `ANTHROPIC_DEFAULT_OPUS_MODEL`, the default model on Agent Platform can become the Sonnet model he set. On Microsoft Foundry, the value for `ANTHROPIC_DEFAULT_SONNET_MODEL` is the newer model's deployment name.